If you want to check an answer that Claude found for you in Slack, you can open the material behind it. That is possible because every answer-finding result from Claude Tag comes paired with its source. It makes no difference whether Claude searched docs connected to the channel or the history of the channel itself; the reply names where the answer came from.